**Release numbers for the beta Files namespace change**

The beta Files namespace in the Anthropic SDKs changed in these releases: C# 12.44.0, Go 1.68.0, Java 2.59.0, PHP 0.45.0, Python 1.2.0, Ruby 1.67.0, TypeScript 0.122.0, and Rust 0.1.0, which was Rust's first release. Starting with them, the namespace stopped sending the `files-api-2025-04-14` beta header. It also began returning the same shapes as the stable namespace, under type names prefixed with `Beta`.